**Will my lesson plan be full of abbreviations like "SEP"?**

It shouldn't be. The `k12-lesson-plan-creation` skill, published in anthropics/k12-teacher-skills and included with Claude for Teachers, requires framework names to be spelled out in every teacher-facing document, which covers the lesson plan and the observation template. Its example is to write *Science and Engineering Practice*, not bare *SEP*. The reason given is practical: "a teacher should never need to look up an acronym." A science teacher skimming a plan before class should be able to read each framework name in full.